About two days passed between a Slack exchange and two document types reaching production, in a case reported in the Claude Tag guide for startups. A backlogged request for 753 support in a web app had left one large retailer's shipments delayed. After a PM wrote "@Claude, you should build one," Claude requested real examples so it could build to the actual format, then opened a draft pull request. It followed the next morning with a ticket and a second PR for the accompanying 754 response. The company was Orderful, an EDI platform linking companies and trading partners by API or browser.